**Does your platform mark customers at all?**

Settle this question before you report a failed marking call for Enterprise Frontier Safeguards (EFS). A platform whose customers apply to Anthropic directly neither marks them nor receives the eligibility list. For that platform, a 404 on the newest list version and a 403 on a mark require no action. A platform outside that arrangement should bring a 403 on a mark to its Anthropic account team.